**Save to claude.ai** is a Claude for M365 option that stores a skill in the user's Claude account instead of in `claude-local-skills` on the device. It appears only when the add-in connects to claude.ai with a Claude account. A skill saved this way is the exception to the general rule: chat history, uploaded skills, and connector registrations are not synced between devices and are not backed up on any server. The add-in still sends the contents of chat history and skills to the deployment's model endpoint when Claude uses them.